For a data-science tutoring site, a developer wants students to see which command Claude is about to run as it appears, without waiting for the whole reply.

Streaming on the Claude API covers this for the code execution tool, which runs Bash commands and file operations in a sandboxed container. With `"stream": true` in the request, a call opens with a `content_block_start` event for a `server_tool_use` block. Its `name` identifies the sub-tool, for example `bash_code_execution`. The input follows as partial JSON in `content_block_delta` events whose delta type is `input_json_delta`:

```sse
event: content_block_start
data: {"type": "content_block_start", "index": 1, "content_block": {"type": "server_tool_use", "id": "srvtoolu_xyz789", "name": "bash_code_execution"}}

event: content_block_delta
data: {"type": "content_block_delta", "index": 1, "delta": {"type": "input_json_delta", "partial_json": "{\"command\": \"python analyze.py\"}"}}
```

The site can show a "preparing command" label on the start event, then build the command display from the `partial_json` text.